A procurement officer comparing plans has written "no data kept" next to Claude for Enterprise in her notes on Claude Code, assuming that the Enterprise plan brings this automatically.

The note needs correcting. For commercial users (Team, Enterprise, and API), Anthropic's standard retention period for Claude Code data is 30 days. Zero data retention, abbreviated ZDR, is available to qualified accounts for Claude Code on Claude for Enterprise, but the standard Enterprise plan does not include it. ZDR is enabled on a per-organization basis by the customer's account team after they confirm eligibility. If her company wants it, the step is to ask its account team. Until ZDR has been enabled for that organization, the standard 30-day period is the figure to write down.